Two teachers share a planning room. One is adapting a biology lesson and the other a civics lesson. Neither has said where they teach, and nothing in their lessons reveals it.

The `k12-lesson-differentiation` skill in Claude for Teachers treats the two cases differently when no state is found. For math, ELA and science it proceeds with national defaults: CCSS for math and ELA, and NGSS for science. The biology lesson goes ahead on NGSS, and the teacher plan gets a single footer line following this template:

"Standards applied using [CCSS / NGSS] — if you're in Texas, Virginia, Oklahoma, or another state with a distinct framework, share your state and I'll re-anchor."

Social studies does not proceed on a default. For the civics lesson, the skill tells Claude to ask the teacher what state they teach in before proceeding.